Skills, commands and workflows with one particular name, along with skills and prompts of that name from MCP servers, were made to load again in Claude Code 2.1.283. The release did this by undoing a name reservation that version 2.1.282 had introduced. The name was `claude-ai`, and with the reservation gone, a rule of this shape is handled as an ordinary prefix rule:

```
Skill(claude-ai:*)
```